Counting events gives an unreliable total of deleted Claude Code agents in the Claude API's compliance feed. A Slack channel agent removed together with its workspace's agent is listed on the parent's event and usually gets a separate, possibly later-dated event too, but some of those separate events are missing. The separate event points to the parent through `cascaded_from_agent_id`, always with an empty `cascaded_agent_ids` and `cascaded_agent_ids_truncated` false. For a total without duplicates, collect the values of `agent_id` and `cascaded_agent_ids` from the `ccr_agent_deleted` activities at GET `/v1/compliance/activities` and count the distinct IDs.